Meaningful insights from complex information require handling three things: nuance, context and scale. Traditional retrieval methods, RAG among them, cannot manage these for knowledge workers facing exponentially growing data volumes. That is the argument made in the Claude customer case study of Hebbia, a company whose platform uses Claude to analyze large sets of complex documents for clients such as asset managers, investment banks and law firms.